**Q: It seems to me that ending an outreach sequence isn't enough and you also have to note why it ended. Is that part of the outreach-composer skill in Anthropic's Small Business plugin?**

Yes. The skill's instruction is "Record every stop reason." The stop reasons it lists are a reply, a request to be removed, a hard-bounced email, and four touches with no engagement. It gives two grounds for keeping the record. The next run needs to know why the earlier sequence ended. And, in the skill's view, contacting someone the owner already burned is worse than not contacting them at all.